The `model` ID that you plan to deploy, such as `"claude-fable-5-2"`, is the one to pass when recounting prompts during a migration. This applies when moving from a model before Claude Opus 4.7 to Claude Fable 5, 5.1 or 5.2 or Claude Mythos 5, 5.1 or 5.2. Old counts should not be reused to estimate costs or context window fit, since the newer tokenizer produces roughly 30 percent more tokens, depending on content. With the Anthropic Python SDK:

```python
client = anthropic.Anthropic()

response = client.messages.count_tokens(
    model="claude-fable-5-2",
    system="You are a scientist",
    messages=[{"role": "user", "content": "Hello, Claude"}],
)
print(response.json())
```